Before a budget meeting, a head of product operations is asked what another company actually gained from putting an AI model inside its design tools. She wants the reported outcomes as a short list.

Anthropic's case study on Figma, the collaborative design and development platform whose Figma Make product runs on Claude, gives four key results. Designers, developers and product managers create working prototypes or apps in minutes, without writing code. Teams explore more design and product ideas by automating time-consuming tasks. Non-designers can now visualize ideas, which brings more people into the design process. And Claude Sonnet consistently delivered on code quality, design intent and speed. These are the results as Anthropic reported them, so she can present them in the meeting with that attribution.